**Q: Getting `Claude Code couldn't read your claude.ai connectors` from `claude mcp add --web`. My internet works, so what else could it be?**

The network is only one of four things to check when Claude Code stops with that message:

1. A claude.ai login is active, which `--web` requires.
2. Connectors (MCP servers on your claude.ai account) aren't turned off.
3. `CLAUDE_CODE_SAFE_MODE` isn't set.
4. Your network allows claude.ai specifically.

Keep this separate from the similar-sounding `Claude Code couldn't reach claude.ai`. For that one, simply try the command again, and check your network connection if it fails repeatedly.